A library's research helper uses the Claude API with tools for searching by author, title and subject. The test for one question expects an author search followed by a title search. The model searches by subject, finds the right book, cites the catalogue record, and is marked wrong.

The fault lies in the grader, the function that scores each output. It is grading the path instead of the outcome. Requiring an exact tool-call sequence, a particular phrasing or a specific intermediate step fails a model that solved the task in a different valid way. The grader should check that the answer is correct and appropriately grounded, without dictating the trajectory. Here that means confirming that the named book is the expected one and that the answer rests on the catalogue, whichever searches led there.